The setting that lets API keys perform sensitive actions is an exception to the Claude Console default introduced on January 7, 2027, under which API keys can't do things such as invite members. Anthropic turned this setting on for most organizations whose keys had recently performed sensitive actions, so that existing scripts would keep working. The setting also lets API keys manage admins, so an admin of the organization should check it.